**Q: I wrote a small plugin that rewords a built-in tool's entry through `tool.list`. My understanding is that Claude Code's sec-default mod leaves that alone, since the tool isn't my employer's. Am I right?**

Yes, in the usual case. sec-default, the mod that shields an organization's settings and tools from plugins a person installs, leaves every tool that is not the organization's as the user tier (where your plugin runs) left it. That includes your rewording of a built-in.

The exception comes when a plugin in the organization's `prepend` tier hooks `tool.list`. What that plugin added can't be told apart from what the engine built, so every listed name then keeps the organization's entry, and your rewording does not stand.